**Q: Using Python and a raw schema for Claude structured outputs. Do I get a dict back automatically?**

Not from `client.messages.create()`. Structured outputs make the response follow your JSON schema, and that JSON arrives as a string in the response's text content block. Pick the block whose `type` is `"text"` and decode it with `json.loads()`:

```python
import json
import anthropic

client = anthropic.Anthropic()

response = client.messages.create(
    model="claude-opus-5-6",
    max_tokens=1024,
    messages=[{"role": "user", "content": "Which city? The meetup is in Lisbon."}],
    output_config={
        "format": {
            "type": "json_schema",
            "schema": {
                "type": "object",
                "properties": {"city": {"type": "string"}},
                "required": ["city"],
                "additionalProperties": False,
            },
        }
    },
)
text = next(block.text for block in response.content if block.type == "text")
result = json.loads(text)
```

After the last line, `result` is a Python dict with the `city` key that the schema required. The `next(...)` expression selects the first text block in `response.content`.